When a Claude agent works through a long ledger a few rows at a time, every additional page is another tool call and another wait for the model to begin responding. If each lookup returns twice as many rows, the same ledger is covered in fewer lookups and the task finishes sooner, although requests carry more input tokens. For tools on the Claude API that serve long, paginated results, the recommended adjustment is to return bigger pages.